# How to run a tool loop on Claude Sonnet 5.5 with `between_tools`

Claude Sonnet 5.5 on the Claude API turns thinking off with the thinking type `"between_tools"`. These steps cover a loop in which Claude calls tools several times in one turn.

1. **Send the right type.** Use `high` effort or lower:

   ```json
   {"thinking": {"type": "between_tools"}, "output_config": {"effort": "high"}}
   ```

   Claude Sonnet 5.5 refuses `{"type": "disabled"}` with a 400 error that opens: `To turn thinking off on this model, send "thinking": {"type": "between_tools"} instead of {"type": "disabled"}.`

2. **Expect `thinking` blocks anyway.** Claude Sonnet 5.5 does no thinking before it responds in this mode, yet it writes brief notes between tool calls. These notes are called progress updates, and the response delivers them as `thinking` blocks that hold summary text. Their presence does not mean that the setting failed.

3. **Return those blocks as received.** When you send the turn back to the API, include the `thinking` blocks unchanged along with the rest of the turn. Do not strip or edit them.

4. **Clean the prompt.** If tool calls or internal tags such as `<thinking>` turn up in the text, look for an instruction that tells Claude not to think and delete it. Such wording makes the tags more likely, both with `"between_tools"` on Claude Sonnet 5.5 and with thinking off on Claude Opus 5.

5. **Plan for Claude Sonnet 5.6 if your interface shows the updates.** That model hides longer progress updates by default. An update that runs past a sentence or two arrives as an empty `thinking` block until you set the thinking display value to show it.